**Before I launch a competitor-pricing job on Claude Managed Agents, what has to be set up so it can actually read vendor websites? My environment uses `limited` networking.**

Check two places. On the agent, both web tools in the `agent_toolset_20260401` entry must be on (TypeScript):

```typescript
configs: [
  { name: "web_fetch", enabled: true },
  { name: "web_search", enabled: true },
],
```

On the environment, list the sites the job reads in `allowed_hosts`. Under `limited` networking, `web_search` and `web_fetch` reach only those hosts. An empty list leaves the tools enabled but useless, since they return no page or search result.

Choose the entries with care, because the list is not scoped to the web tools. Every host you add is also reachable from the sandbox.